**Q: I want to read what people are saying in a Zoom meeting while it's still going on, not after it ends. What do I use, and can I just start?**

A: Use Zoom's RTMS SDK. The AI Companion Integration guide in the partner-built Zoom plugin for Claude (in the GitHub repository anthropics/knowledge-work-plugins) names it as the tool for live transcript streaming during meetings. Two prerequisites come first. You need RTMS access approval from Zoom, and you need server infrastructure that can handle WebSocket connections. Once both are in place, your server can receive the transcript as the meeting runs. The guide itself gives only a short example, and it points to the plugin's `rtms` skill for the full RTMS documentation.